Registering a missing brand in QuickDesign's Spy Brands ad library is only a step toward the request the user first made, and the QuickDesign skill directs Claude back to that request once the add is finished. Depending on the task, that may mean a Brand DNA scrape or a call to `spy best-ads`. It may also mean fetching the new brand's ads with `quickdesign spy brand-ads <new-id> --status active --sort most_impressions --human`.